# How to list Claude Academy enrollments with curl

List Academy Enrollments is a beta endpoint of the Claude API that reports how far an organization's members have gotten in Claude Academy courses. Each enrollment covers one member's progress in one course.

**1. Confirm that the organization is eligible.** Only Claude Enterprise organizations can call this endpoint. Claude Platform (Claude Console) organizations cannot use it, and neither can organizations with HIPAA readiness enabled.

**2. Get the right key.** The accepted credential is an Admin API key with the `read:academy` scope. Put it in the `ANTHROPIC_API_KEY` environment variable.

**3. Send the request.** The call is `GET /v1/organizations/academy/enrollments`:

```bash
curl https://api.anthropic.com/v1/organizations/academy/enrollments \
    -H 'anthropic-version: 2026-10-21' \
    -H "Authorization: Bearer $ANTHROPIC_API_KEY"
```

Two headers appear here. The first, `anthropic-version`, carries the value `2026-10-21`. The second, `Authorization`, passes the key as a bearer token, and it is in double quotes so that the shell expands the variable.

**4. Read the result.** A 200 response is a JSON object with two top-level fields. The `data` field is an array of enrollment objects, and `next_page` is a token for the following page of results, or null.

**5. Fetch more pages.** A page holds 20 enrollments unless `limit` is set to another value from 1 to 1000. To continue, send the request again with the `next_page` value in the query parameter named `page`.

The list contains only current members' enrollments that count toward the organization, and an enrollment can drop out of it without notice, for example when a member leaves the organization.